**Which module do `MessageParam` and `Model` live in for the Claude Rust SDK, and what should `main` look like? I keep guessing at the paths.**

They're in `anthropic::types::messages`, next to `MessageCreateParams`. `Client` comes from the `anthropic` crate root. A program that uses structured outputs starts like this:

```rust
use anthropic::{
    Client,
    types::messages::{MessageCreateParams, MessageParam, Model},
};

#[tokio::main]
async fn main() -> anthropic::Result<()> {
    let client = Client::from_env()?;
    let prompt = "Extract the name: Lee Park wants a demo.";
    let question = MessageParam::user(prompt);
    let params = MessageCreateParams::builder()
        .model(Model::ClaudeOpus5_6)
        .max_tokens(1024)
        .messages([question])
        .build();
    Ok(())
}
```

`main` is async under `#[tokio::main]` and returns `anthropic::Result<()>`. `Client::from_env()?` creates the client, and `MessageParam::user(prompt)` builds the user turn. To get typed JSON back, pass `params` to `client.messages().parse::<T>(params).await?` before the `Ok(())`, where `T` derives `Deserialize` and `JsonSchema`.